# Self-test: `limited` networking in Claude Managed Agents

These questions cover a change from October 7, 2026, when a cloud environment's `allowed_hosts` list started to apply to the `web_search` and `web_fetch` tools under `limited` networking.

**1. An environment enables `allow_package_managers` and `allow_mcp_servers` but leaves `allowed_hosts` empty. What can the web tools return?**
Nothing. Those two settings contribute no hosts to the web tools, and with no listed hosts there are no pages from `web_fetch` and no results from `web_search`.

**2. Both tools meet a host that the list does not match. Do they react alike?**
No. `web_fetch` hands the agent a `url_not_allowed` error result. `web_search` leaves that host's results out.

**3. `allowed_hosts` is `["example.com"]`, and the enabled `web_fetch` tool lists `docs.example.com` in `allowed_domains`. What happens at session creation?**
The request fails with a 400 error. Each `allowed_domains` entry of an enabled web tool must be within `allowed_hosts`, and a host entry that does not begin with `*.` matches only that exact host.

**4. Can the entry be added later through a session update?**
That update fails with a 400 error too. The two fixes are adding the host to `allowed_hosts` and dropping the entry from `allowed_domains`.

**5. What side effect comes with adding the host?**
The sandbox gains access to it along with the web tools.

**6. Does the same limit apply in a self-hosted environment?**
It does not. Self-hosted environments and `unrestricted` networking place no such limit on these tools.